**Q: I'm nervous about running the test script in the Anthropic Terraform provider repo. My understanding is that by default it skips the tests that touch real cloud resources. Is that correct?**

That is correct. In anthropics/terraform-provider-anthropic, this command executes the schema and unit tests:

```sh
$ scripts/test
```

It does not run acceptance tests by default. Acceptance tests are the ones that interact with real resources in the cloud, and running them could incur fees, which is the reason the script leaves them out. They run only when you opt in through the `TF_ACC` environment variable. A passing default run therefore tells you about the schema and unit tests, and nothing about the acceptance tests.